**Code review: a script that changes an API key's status**

The change under review calls the Claude API's Update API Key endpoint (beta) to set a new status on one of the organization's keys:

```bash
curl https://api.anthropic.com/v1/organizations/api_keys/$API_KEY_ID \
    -H 'Content-Type: application/json' \
    -d '{"name": "", "status": "disabled"}'
```

**Comment 1: `"disabled"` is not a status.** The `status` body parameter allows three values: `"active"`, `"archived"` and `"inactive"`. Pick one of those. The pull request title says "set key inactive", so `"inactive"` is the match.

**Comment 2: drop the empty name.** It looks like a placeholder added on the assumption that `name` is required. Both body parameters of `POST /v1/organizations/api_keys/{api_key_id}`, `name` and `status`, are optional, and both accept null. An empty string is also below the one-character minimum for `name`. A status change can send `status` by itself.

**Comment 3: the request has no credential.** The call authenticates with an `Authorization: Bearer` header. Add `-H "Authorization: Bearer $ANTHROPIC_API_KEY"`, in double quotes so that the shell expands the variable.

**Comment 4 (non-blocking): the version header.** `anthropic-version` is optional on this endpoint, so leaving it out does not block the merge. The suggested revision includes it with the value `2026-10-21`.

Suggested revision:

```bash
curl https://api.anthropic.com/v1/organizations/api_keys/$API_KEY_ID \
    -H 'Content-Type: application/json' \
    -H 'anthropic-version: 2026-10-21' \
    -H "Authorization: Bearer $ANTHROPIC_API_KEY" \
    -d '{"status": "inactive"}'
```

The `Content-Type: application/json` header and the URL in the original were already correct.